**Q: Some of my older Claude Code chats moved to Archived sessions in VS Code, and I never archived them. Why, and can I stop it?**

The Claude Code VS Code extension archives a session on its own once it has gone 14 days without activity. Three kinds of session are exempt: ones that are open, ones that are unread, and ones that belong to a group.

The `archiveInactiveSessions` setting controls this behavior. Use it to pick a different number of days or to switch automatic archiving off.

Don't treat the archive as permanent storage. Claude Code's automatic cleanup, which deletes sessions after 30 days by default, removes archived sessions too.